**Timeline of a TLS-terminated tunnel in Anthropic Sandbox Runtime**

This sequence applies when `network.tlsTerminate` is set in Anthropic Sandbox Runtime (srt), the tool that routes sandboxed network traffic through a filtering proxy.

**CONNECT.** The client asks the proxy for a tunnel. For an allowed host that is not in `excludeDomains`, the answer is `200`. When `maxTunnels` tunnels (default 256) are already terminated, the answer is `503` with `X-Proxy-Error: too-many-tunnels`, whether or not the tunnel would have carried TLS.

**First bytes.** If they are a TLS ClientHello, the opening message of a handshake, srt terminates TLS in its own process on the tunnel's own socket. Other bytes are tunnelled opaquely, or refused with `refuseOpaqueTunnels`.

**Certificate.** The leaf certificate is minted for the ClientHello's server name. The CONNECT target is used instead when no name is sent, when the name is not a plain DNS name (one with an underscore, for example), and always with `requireHostMatch`, which also answers `421` to requests with a non-matching or non-plain name.

**Handshake deadline.** A handshake unfinished `handshakeTimeoutMs` (default 10 s) after the CONNECT closes the tunnel.

**Requests.** An HTTP server that never listens receives the decrypted connection. Each request passes `filterRequest` and the credential hooks, then travels upstream over a separate, certificate-verified TLS connection. If no whole request head arrives within 10 s of the ClientHello, the idle tunnel is closed. A complete request can wait for its response indefinitely.

**After a response.** An idle tunnel closes 6 s later if no request follows, 1 s beyond the `Keep-Alive: timeout=5` that responses carry.

**Stalls.** When a request is incomplete or held back for a stalled upstream, or the client takes none of its queued data, the tunnel closes 300 to 360 s after anything last moved.